**Q: Building a throttle for a PHP batch script. I need the rate-limit headers from Claude API responses, including when a request fails. Where do I read them?**

For a successful call, go through `->raw`, which returns the HTTP response, and read each header with `getHeaderLine()`. In the Claude API PHP SDK the raw methods take a single array of camelCase keys:

```php
$response = $client->messages->raw->create([
    'model' => 'claude-opus-5-6',
    'maxTokens' => 1024,
    'messages' => [['role' => 'user', 'content' => 'Hello']],
]);

$remaining = $response->getHeaderLine('anthropic-ratelimit-requests-remaining');
$reset = $response->getHeaderLine('anthropic-ratelimit-tokens-reset');
$message = $response->parse();
```

`parse()` still gives you the normal message afterward. When the request ends in an error, catch the exception and read the headers from its `$e->response` property instead.